The agent's environment can be part of an eval input when the Claude flow under test is agentic. Alongside the prompt, a case may specify a container image, a workspace, or a path to a docker image in which the agent runs. This follows the general rule for evals of Claude apps: every case carries all that the entry point (the function, endpoint or script that starts the flow) consumes for one example.